**Worked example: pairing custom-named AWS variables in Claude Code**

A developer keeps an AWS credential in `MY_KEY_ID`, `MY_SECRET_KEY` and `MY_SESSION_TOKEN`, and wants Claude Code's sandboxed commands to see placeholders while AWS calls still succeed. Had the names been `AWS_ACCESS_KEY_ID`, `AWS_SECRET_ACCESS_KEY` and `AWS_SESSION_TOKEN`, masking their whole values would be enough, because Claude Code links that trio automatically. Custom names call for `sandbox.credentials.awsPairs`, which groups masked variables into one credential so that the sandbox proxy can re-sign SigV4 requests. The key is unset by default and works in user or managed settings only, so this goes in `~/.claude/settings.json`:

```json
{
  "sandbox": {
    "credentials": {
      "envVars": [
        { "name": "MY_KEY_ID", "mode": "mask" },
        { "name": "MY_SECRET_KEY", "mode": "mask" },
        { "name": "MY_SESSION_TOKEN", "mode": "mask" }
      ],
      "awsPairs": [
        {
          "accessKeyIdVar": "MY_KEY_ID",
          "secretAccessKeyVar": "MY_SECRET_KEY",
          "sessionTokenVar": "MY_SESSION_TOKEN"
        }
      ]
    },
    "network": {
      "tlsTerminate": {}
    }
  }
}
```

All three `envVars` entries mask the full value. That is required: a paired variable can't use `extract` or `decode`, and it can occupy just one slot across all pairs. Masking `MY_SECRET_KEY` alone would make requests fail at AWS.

`sessionTokenVar` is the optional slot. Because it is set here, the proxy sends the real token as `x-amz-security-token` on the requests it re-signs.

To list the hosts where re-signing can happen, the developer adds `injectHosts` to the `MY_KEY_ID` entry, since the access key ID entry's list is the one the proxy consults. Each of those hosts also has to be allowed by `sandbox.network.allowedDomains`.

Reusing a conventional name changes things. Putting `AWS_SESSION_TOKEN` in this pair, for instance, would replace the automatic pairing of the conventional trio.